# Troubleshooting: Claude Code behind gateways and third-party providers after 2.1.285

These entries cover behavior that changed in Claude Code 2.1.285 (September 29, 2026).

**The conversation grows past what my gateway accepts.**
Sessions that reach the model through a custom `ANTHROPIC_BASE_URL` were changed to use the 1M context window on models that have one: Opus 4.7+, Sonnet 5+ and Fable. If your gateway stops at 200K, run this in the session:

```
/autocompact 200k
```

**The signed Host header now contains a port.**
This was a deliberate change. For Bedrock, Mantle and Claude Platform on AWS, a request to a base URL with a non-default port began including that port in the Host header covered by the SigV4 signature (the AWS request-signing scheme).

**A timed-out request keeps being sent again.**
When the request in question is a non-streaming fallback request, the environment variable `CLAUDE_CODE_NONSTREAMING_TIMEOUT_RETRIES`, new in this release, caps how many times it is re-sent after timing out.

**My unattended run started in auto mode.**
Auto mode is one of Claude Code's permission modes. On third-party providers, or with telemetry off, `claude -p` and Python Agent SDK sessions were changed to start in it whenever no permission mode is configured, matching interactive sessions. The `--permission-mode` flag still takes priority:

```bash
claude -p "summarize the open TODOs" --permission-mode <mode>
```

Run `claude --version` first to confirm which version is installed.